**Q: Own server, Docker installed. Enough for the Agent Battle event server?**

Yes, with HTTPS in front of it. Any Docker host is hosting option C for the Agent Battle event server in anthropics/cwc-workshops. Set `WORKSHOP_KEY` (the secret shared with participants' bots) and `ADMIN_KEY` (the private facilitator key), then start it with Docker Compose:

```bash
WORKSHOP_KEY=devkey ADMIN_KEY=$(openssl rand -hex 16) docker compose up -d
```

Front the server with anything that terminates HTTPS, such as Caddy, an ALB or a cloudflared *named* tunnel. Also set `PUBLIC_URL` to the server's public base URL.